**I've got a provider's 10-digit NPI and nothing else. How much can Claude tell me from that alone?**

With the NPI Registry connector, Claude can retrieve a complete provider record. Its `npi_lookup` tool takes a National Provider Identifier (NPI) and returns credentials (MD, DO, RN, PA-C and so on), primary specialty/taxonomy codes, state license numbers, practice addresses, phone numbers and enumeration status. You could ask, "Look up the provider with NPI 1679576722 and show me the license numbers and states on their record." Those license numbers and states are what the provider reported, and they do not prove that a license is active. For that confirmation, check with the state licensing board.